Two requests with the same system prompt can reach the Claude API moments apart, and the second may still get nothing from the cache. Arrival order alone does not decide the outcome. What matters is whether the first request's response has started to stream by then, since an entry that is mid-write is invisible to everyone else. This rule is the concurrent-request timing constraint of prompt caching, the feature that reuses an exact prompt prefix marked with `cache_control`.